**I was about to add the Read and Write Apple Notes extension to Claude, and I noticed its marketplace page talks about Messages and Contacts. Am I misreading it? And will my Mac ask me first?**

You read it correctly. The listing on claude.com describes an extension for the macOS Notes app, yet its permissions sentence names other apps: "It uses macOS automation features to interact with the Messages app and requires your explicit permission through macOS security prompts before accessing Messages or Contacts." According to the listing, then, the extension relies on macOS automation and needs your explicit permission through the system's security prompts. What that sentence says the prompts protect is Messages and Contacts. All four listed tools (`list_notes`, `get_note_content`, `add_note`, `update_note_content`) are named for notes, and the listing doesn't explain the mismatch.